**Reconnecting a reply after a restart**

Kwame operates a long-running migration agent built on the TypeScript Agent SDK. After a restart cuts a turn short, he wants the continued work attached to the original request.

Under `CLAUDE_CODE_RESUME_INTERRUPTED_TURN`, Claude Code generates a prompt that continues the interrupted turn. The `user_message_uuid` field, which echoes the `uuid` of the message being answered, then follows these rules:

- If the interrupted turn's last prompt was a regular message Kwame sent (no `isSynthetic: true`), the continued turn answers it at first, whether it opened the turn or was picked up midway. This echo needs Agent SDK v0.3.268 or later.
- Otherwise, the continued turn initially answers none of his messages.
- A regular message picked up between tool calls becomes the answered message from then on.

To tell the continued turn's frames from the interrupted attempt's, Kwame reads `resume_reason`.